On startup, a translation agency's job scheduler sizes its worker pool from one response header that states how many requests it may make. Running the OpenAI Python SDK against the Claude API with `claude-opus-5-6`, the scheduler finds no such value and falls back to a single worker.

The header name is the cause. Anthropic's OpenAI SDK compatibility layer, meant mainly for testing Claude models from OpenAI client code, does not return `x-ratelimit-limit-requests`. The request limit is sent in `x-ratelimit-requests`. Given the response headers as a dictionary, the lookup for Claude calls changes by one name:

```python
def request_limit(headers):
    # x-ratelimit-limit-requests is not returned by the Claude API
    return headers.get("x-ratelimit-requests")
```

The limit itself follows Anthropic's standard rate limits for the `/v1/messages` endpoint. The scheduler's reads of `x-ratelimit-remaining-requests` and `x-ratelimit-reset-requests` need no edit, since both headers are fully supported.